Creativity and reasoning in writing security rules, triaging alerts and analyzing them were the qualities that settled one cybersecurity company's comparison of multiple AI models. Its founder also pointed to contextual understanding and the handling of complex security scenarios as strengths that stood out. The company was Panther, the founder was Jack Naglieri, and the winner was Claude; in Anthropic's case study he mentioned Haiku and Claude 3.5 Sonnet as the models Panther drew on.